In a Claude Enterprise organization, a member whose role is Custom gets access solely from the custom roles attached to their groups. When not one of those custom roles includes Claude Code, logging in from Claude Code is refused, and nothing adjusted inside Claude Code can change that outcome. The refusal appears on the sign-in page as `Authorization failed`, with the text `Claude Code access has not been granted for this account. Contact your administrator.`